# Four beliefs about streamed tool calls in Python that cause bugs

Each statement below sounds reasonable to a developer using the `anthropic` Python SDK with the Claude API, and each is wrong.

**"No exception was raised, so the arguments are whole."** Eager input streaming sends a tool's input as it is generated. Under it, the SDK raises `ValueError` only when the JSON defeats its parser entirely. An input that was cut off arrives as a partial object, and malformed JSON may be shortened with no warning at all. A quiet stream says nothing about completeness.

**"The input matched my schema, so the file path is fine."** A schema can establish that `path` is a string. It cannot establish that the string points somewhere acceptable. Claude produced that value, which makes it untrusted output, and your code must keep it inside a project root directory before any write happens.

**"`generate_tool_call_response()` just fetches a result."** On the runner returned by `client.beta.messages.tool_runner(..., stream=True)`, that method executes the tools. Read the turn's `stop_reason` first. Unless the value is `tool_use` or `pause_turn`, leave the loop at once and never make the call for that turn.

**"After an error I can loop over the same runner again."** A consumed runner cannot be iterated a second time. Recovery from a streaming failure requires a freshly constructed runner, started from conversation history that your application recorded along the way.

The first two mistakes let bad data reach a tool. The third runs a tool on a turn that should have ended the loop, and the fourth leaves retry code that cannot work.